**Q: Do I have to learn special commands to get help from the agents in the Pixeltable plugin, or can I just describe what I want?**

You can describe what you want in plain language. The Pixeltable plugin in the Claude marketplace has two built-in agents, a Pipeline Architect and a Debugger, and ordinary requests get Pixeltable guidance from them. The plugin's listing gives three example requests:

- "design a RAG pipeline for PDF documents"
- "debug why my computed column returns empty results"
- "set up a video search table with embedding indexes"

Slash commands exist too, for two specific jobs: `/scaffold` creates a new Pixeltable project from a template, and `/add-provider` integrates an AI provider into your pipeline.